After feeding in a batch of post-closing news, Kenji, a deal lead in a legal department, needs to check that the right records moved and to learn whether anything now looks worse.

The integration-management skill in Anthropic's corporate-legal plugin has Claude show a summary after any update, manual or uploaded. It gives the number of items updated, each status change from old to new, and any new flags:

```
Updated [N] items.

Changes:
  CON-003 Salesforce: not_started → obtained
  W-014 Entity rationalization: in_progress → complete

New flags:
  CON-007 [Counterparty]: refused — PA obligation may be unmet. Consider:
  outside counsel review of indemnification claim. ⚠️
```

PA stands for purchase agreement. The sample flag concerns a refused consent: it says that the obligation may be unmet and suggests considering outside counsel's review of an indemnification claim. Kenji can compare the listed changes with what he reported.